**Which repo, mounted where, with what token? (Managed Agents, Ruby)**

Three questions have to be answered when a GitHub repository is mounted into a Claude Managed Agents session from Ruby, and each answer has its own key. The address of the repository, for instance `"https://github.com/org/repo"`, goes in `url`. The place where it should appear, for instance `"/workspace/repo"`, goes in `mount_path`. The GitHub token, shown here as a `ghp_` placeholder, goes in `authorization_token`. These keys sit beside `type: "github_repository"` in one session resource.

```ruby
resources = [
  {
    type: "github_repository",
    url: "https://github.com/org/repo",       # which repository
    mount_path: "/workspace/repo",            # where it is mounted
    authorization_token: "ghp_your_github_token"
  }
]
```